**A Clinical Trial Forecast prompt refers to topics/<section>/SECTION.md, but my project folder doesn't have it. Did a step fail?**

Its absence does not point to a failure. The file `topics/<section>/SECTION.md` is not written in runs of the Clinical Trial Forecast skill, which is published in the anthropics/life-sciences repository. The skill's integrator prompt allows for this in its own text, saying that the file "may not exist". It is one of the known differences between the file layout that a prompt describes and the layout that a run of this skill really has.